Claude Code Review starts without a monthly spend limit of its own, and that includes organizations on a trial of their plan. A limit exists only after one is set. To set it, go to claude.ai/admin-settings/usage and configure the limit for the Claude Code Review service. The amount applies to the whole organization.